Two databases exist side by side during a self-hosted Claude Managed Agents restore, because the current one stays until you delete it, so check disk space before starting. Prepare the old release's archive and settings, and turn off idle cleanup. On Kubernetes, have a database administrator login ready, as you will create, rename, and delete databases. Finally, gather what was produced when the database was backed up: the encrypted dump, `cma_server-<old-version>.dump.age`, and its key, `cma-backup.agekey`. Decrypting the dump takes `age` version 1.4.0 or later.